**403 when listing users, but listing organizations works with the same key**

*My Compliance Access Key has `read:compliance_org_data`. I thought that scope covered the entire directory. Why does the users call fail?*

That scope covers only part of it. In the Claude Compliance API, the directory and effective-settings endpoints need `read:compliance_org_data`, with three exceptions: the user, user-preference (beta, Claude Enterprise organizations only), and group-member endpoints need `read:compliance_user_data` instead. List organizations succeeds with your key, while List organization users returns 403 Forbidden because the key lacks `read:compliance_user_data`. When a Compliance Access Key is meant for enumerating the directory, create it with both `read:compliance_org_data` and `read:compliance_user_data`.